**Rule coverage for Anthropic's /20 outbound block**

The block `153.61.208.0/20` belongs to Anthropic's outbound addresses, the ones it sends requests to customer systems from. It is made up of two smaller ranges:

```text
153.61.208.0/21
153.61.216.0/21
```

A single firewall entry for the `/20` takes in both of them. Anthropic's other outbound range, `160.79.104.0/21`, carries a mix of traffic, and an entry for it by itself leaves both smaller ranges uncovered.